"How to get to production faster with Claude Managed Agents" is the title of a session at Code w/ Claude 2026. Its billing promised two things. The first was coverage of the fundamentals of building and deploying a production-grade agent. The second was a firsthand account of how Rakuten is using Managed Agents, an offering on the Claude Platform, to power its work.